Code that targets Claude Haiku 4.5, Claude Sonnet 4.6, Claude Opus 4.5 or Claude Opus 4.6 through `bedrock-runtime` on Amazon Bedrock needs a fallback when it asks for status lines during reasoning. A 400 error is possible but not certain, since Claude 4.6 and earlier models there might refuse the `thinking-display-titles-2026-12-01` header. The fallback is to resend without that header and with a `display` value other than `"titles"`. All four models are still listed as having beta Messages API support for the feature, which is named thinking titles.